**Storage region status `pending`**

`pending` means that a region is verifying the Cloud Storage bucket configured for it under the customer-owned storage control for Claude on Google Cloud's Agent Platform. The status appears in `storage.status` in the Claude API's beta Get Google-Managed Project Data Controls response. Its `failed_checks` array lists the checks that the latest reported verification attempt failed, and the array is empty when none has failed.